A Developer API key that spans several workspaces, because it is scoped to the organization, needs each Claude API call to identify a workspace. Calls to the Admin API, which manages an organization, must not carry that workspace header, since they refuse it. Code that talks to both APIs therefore sends `anthropic-workspace-id` on its Claude API requests and omits it from its Admin API requests.